**Which MCP responses carry caching information**

A Model Context Protocol client that wants to cache a server's tools, prompts, resources or resource templates needs the server to describe how the response may be reused. Five calls were given that information: `tools/list`, `prompts/list`, `resources/list`, `resources/templates/list`, and also `resources/read`, despite it not being a list method. Their results gained a freshness duration named `ttlMs` and a caching-audience field named `cacheScope`. The addition comes from SEP-2549, an MCP proposal created 2026-04-09 with Final status, whose text does not reflect later protocol changes.